Three report tools, named for a brand, a domain and a URL, are `get_brand_report`, `get_domain_report` and `get_url_report`. Alongside them sit five listing tools named for projects, brands, prompts, topics and tags: `list_projects`, `list_brands`, `list_prompts`, `list_topics` and `list_tags`. This split of three report tools and five listing tools describes Peec AI, the Claude marketplace plugin listed for analyzing a brand's visibility across large language models.